Picking a different Claude model won't let a self-hosted session use a memory store on Claude Platform on AWS, since the limit is tied to the environment. In Claude Managed Agents, every session begins with a fresh context by default, and attaching a memory store (beta) is what carries information forward. All models have the feature on this platform, yet sessions that run on self-hosted environments are unable to attach a store on Claude Platform on AWS.